**Tool search: discovery on demand**

Tool search gives Claude a way to find tools dynamically within a large library. It is one of the Claude API's server-side tools, and its benefit is that the full set of tool definitions does not have to be loaded into the context window. The feature suits an application that has many tools while any single request touches only a few of them, such as an internal assistant with hundreds of integrations.